How large is a request once a sprawling schema is attached? The developer of a construction bid analyzer has been guessing by dividing character counts, then sending real requests to see how far off the guess was. Each contractor's bid is long, and the schema covers dozens of cost fields.

Token counting on Claude Platform is the better tool, and it is compatible with structured outputs, the feature that holds Claude's response to a schema given in `output_config.format`. It counts the tokens without compiling the schema. That matters because a real request compiles a JSON output schema before Claude runs, which can add latency when the schema is large.

Hand estimates also miss something. With structured outputs, Claude automatically receives an extra system prompt explaining the output format, which raises the input token count slightly and is charged like any other system prompt.